Millions of short product reviews arrive at a marketplace each month, and a developer tags them by topic with keyword rules because a model call per review seemed too expensive.

Claude Haiku 5.5 has the lowest listed price in the current lineup: from $0.10 per million input tokens and $0.50 per million output tokens. These are starting prices, so the developer should check the full price list when budgeting. The model offers a 1M-token context window and 128K max output on the synchronous Messages API. Claude Haiku 5.5 supports adaptive thinking, in which the model decides how much to think, steered by the effort parameter, whose default on the Claude API is `medium`. Its reliable knowledge cutoff is June 2026.